Ingrid looks after certificates at a publishing house and is planning to replace the certificate authority behind her tunnel's gateway. Her draft plan adds the new authority's certificate next to the current one and also loads a third as a spare for next year.

The third certificate doesn't fit. In the Tunnels API of the Claude API, a tunnel holds at most two non-archived certificates. A non-archived certificate is one still in the trusted set, shown by a null `archived_at` field on its certificate object. The old and the new CA certificates together reach the limit, so Ingrid should drop the spare from her plan.

She adds the new one with Create Tunnel Certificate, `POST /v1/tunnels/{tunnel_id}/certificates`. Because the Tunnels API is in research preview, the request needs `anthropic-beta: mcp-tunnels-2026-06-22`, and the API may change without a deprecation period.